**Claude Desktop on our Windows machines (Claude for Government) says "A Windows security policy is blocking Claude's workspace." Which policy? We have dozens.**

Look at the service logon rights that Group Policy or your MDM (device management) policy applies to the device. Two configurations produce this message. In the first, the policy assigns the **Log on as a service** right but leaves out the `NT VIRTUAL MACHINE\Virtual Machines` group. In the second, the policy lists that same group under **Deny log on as a service**. Check both rights, since either one is enough to trigger the message. The Claude Desktop documentation covers the fix under "Windows security policy blocks the Cowork workspace".